Saving an ordinary configuration change does not clear a tripped Inference hooks circuit breaker. It clears when an update explicitly asks for that, and also when an update enables enforcement. The Claude Compliance API activity feed (`GET /v1/compliance/activities`) shows the explicit case through `reset_circuit_breaker` on the `inference_hooks_config_updated` activity. Because the field reports only whether a clearing request was included, an update that enabled enforcement can have cleared the breaker without carrying one.